**Why don't server tools or MCP connector tools appear in my Claude traces?**

*I registered a tracer provider with the Anthropic SDK and I see my Messages API requests fine. I thought SDK tracing recorded everything.*

SDK tracing doesn't capture those. Four things appear only with OpenTelemetry API tracing, where the spans come from the Claude API:

- each model run within a request
- Managed Agents turns
- server tools, which the API runs
- MCP connector tools, which the API also runs

To get them, add a destination in the Claude Console or with the Admin API, which requires Admin permission. You can leave your SDK tracing in place. With both set up, the SDK spans and API spans for a request appear in a single trace.